A trusted reference, a sense of how the role fits the crew and impressions from an interview are things only the business owner can bring, so the hiring decision remains with the owner. The aim is for that judgment to go to five well-evidenced candidates "instead of on sorting forty PDFs at 10pm." What Anthropic's hiring-screener skill, in the small-business plugin, contributes is a ranked list with evidence attached, and it stops short of making the hire.